A platform engineer keeps her team's Claude Managed Agents resources in Terraform. One of her configurations needs to refer to a notes document that lives in a memory store, and she wants to know which building block stands for that single document.

The Anthropic Terraform provider has a data source for it, `anthropic_beta_bedrock_memory`. It represents a memory, which is a text document at a path inside a memory store. She installs the provider by running `terraform init` on a configuration that uses `source = "anthropics/anthropic"`, the only official source address.

```hcl
data "anthropic_beta_bedrock_memory" "notes" {
  memory_store_id = "memstore_..."
  memory_id       = "mem_..."
}
```

The provider is in public beta. Anthropic notes that there may be breaking changes that require updates to her configuration.